**Session-only effort changes in Claude Code**

Trying a different effort level without affecting other sessions got easier on September 1, 2026, with Claude Code 2.1.257. A new model's default-effort hold, once lifted permanently from the command line, was now lifted just for the session started with `--effort`. While the hold was active, a Remote Control session honored an effort chosen on claude.ai. Inside a running session, the way to limit a change to that session followed the pattern of `/model`: open `/effort` and press `s`.